**Putting Claude apps in front of employees through AWS**

An AWS customer whose goal is to give every employee Claude, rather than to build on an API, can buy Claude's apps with billing through AWS Marketplace. Anthropic calls them secure products for employees and describes the offering as feature-rich. Its name is Claude Enterprise in AWS Marketplace, the Apps choice on Anthropic's "Claude on AWS" page.